Files from one matter stay off limits while Claude works on another, with a single exception: the `Cross-matter context` setting being `on`. With matter workspaces enabled, the work product lands in `~/.claude/plugins/config/claude-for-legal/ip-legal/matters/<matter-slug>/`, and a different enforcement posture or approver for that matter comes from its own `matter.md`. These are instructions in the `cease-desist` skill, which the ip-legal plugin in Anthropic's claude-for-legal repository provides for sending and receiving cease-and-desist letters.